# Sorting exercise: delegate or work directly in a Claude research agent?

A developer builds an agent on Claude Opus 4.6 to learn why users abandon a mobile app's signup flow. It has a subagent tool, which passes a subtask to a specialized helper. No instruction to delegate is needed, because Claude's latest models orchestrate subagents natively once such tools are described well in the tool definitions. The likelier problem is too much delegation: Claude Opus 4.6 has a strong tendency to spawn subagents where direct work would do, and Claude Opus 5 delegates more readily than earlier models.

When that overuse appears, a prompt can state the dividing line. The table applies Anthropic's criteria to this project.

| Step | Choice | Criterion |
| --- | --- | --- |
| Read app reviews, support tickets and survey replies | Subagents | The three can run in parallel |
| Analyze the Android and iOS funnels | Subagents | Independent workstreams with no shared state |
| Digest one huge log apart from the main thread | Subagent | Isolated context is required |
| Find where an error string is defined | Direct | A simple task that grep finishes faster |
| Fix a label in the notes file | Direct | Single-file edit |
| Replay signup screens in order | Direct | Sequential, with context carried across steps |

Delegation rules don't define a good result, so the research prompt needs its own content. The developer states what success means, such as a ranked list of drop-off causes, and asks Claude to confirm each cause in more than one source. For a complex question like this one, the prompt also requests a structured approach built on competing hypotheses, which helps Claude work through a large body of material methodically and revisit its findings critically as evidence accumulates.